All that the owner of a wine importer wants each morning is a line saying whether the overnight label-translation job finished, how it ended and what it cost. The developer wonders if the report requires fetching the agent's plan first.

It doesn't. In Claude Managed Agents (beta), a dynamic workflow is the workflow an agent writes to start a run. Its text is not needed to follow the run, or to report the result or cost. Asking for it would only add a paid turn. Events on the session stream are enough to track runs, as in this Python SDK loop:

```python
for event in stream:
    match event.type:
        case "workflow_run.created":
            open_runs.add(event.workflow_run_id)
        case "workflow_run.status_ended":
            open_runs.discard(event.workflow_run_id)
            print(f"Run {event.workflow_run_id} ended: {event.result.type}")
```

Here `open_runs` is a set of run IDs. The workflow text matters for other goals, such as improving a finished run's quality, cost or speed.